**Which field gives the number of tokens spent on thinking? Python SDK.**

It is `response.usage.output_tokens_details.thinking_tokens`. The Claude API reports the response's total output next to it, in `response.usage.output_tokens`. Check that the details object exists before reading from it. This pattern, where `response` is the result of `client.messages.create(...)`, adds both numbers to running totals:

```python
output = thinking = 0

output += response.usage.output_tokens
if details := response.usage.output_tokens_details:
    thinking += details.thinking_tokens
```

The `:=` assignment binds the details object and tests it in one step, so `thinking` is only updated when `output_tokens_details` is present. The thinking count is a portion of the output count.